Replying quickly to a privacy request reduces the chance of a duplicate request or an early complaint, and it is the first sign a regulator can see that the process works. A short letter sent between the same day and 3–5 days after receipt serves this purpose. It restates the request, confirms it was received, sets out the response clock and target date, and requests any missing identity-verification material, while leaving the disclosure itself for later. That reasoning and format describe the Step 5a acknowledgment letter in `dsar-response`, the Data Subject Access Request skill of Anthropic's privacy-legal plugin.